**Three options shared across an agent's toolset blocks**

`always_allow`, `always_ask` and `auto` are the three options that describe permission for tool execution on a Claude Managed Agents agent as Terraform reads it. The same trio, read-only every time, shows up for web search, for write and for the toolset's default configuration. In the `anthropic_beta_agent` data source of the Anthropic Terraform provider, which is beta pre-release software, the options are nested inside a block called `permission_policy` at each of these paths:

```
tools.agent_toolset_20260401.configs.web_search.permission_policy
tools.agent_toolset_20260401.configs.write.permission_policy
tools.agent_toolset_20260401.default_config.permission_policy
```